# How to get schema-shaped data out of Claude Sonnet 5.6

An invoice extractor on the Claude API needs JSON that matches a schema. The steps below apply to Claude Sonnet 5.6, and to Claude Opus 5.6 except where noted.

**1. Stop forcing a tool call.** A familiar technique defines an extraction tool and sets `tool_choice` to `{type: "tool", name: ...}` or `{type: "any"}`. Both return a 400 on these two models, as they do on Claude Opus 5.5, Claude Sonnet 5.5, Claude Fable 5.2/5.1 and Claude Mythos 5.2/5.1. Token counting with `count_tokens` and Batches fail the same way. Use structured outputs, or keep the tool with `strict: true` for schema-valid arguments, tell the model in the prompt to call it, and send:

```json
{"tool_choice": {"type": "auto"}}
```

**2. Clean the schema.** A structured-output or strict-tool schema may hold only JSON Schema keywords. Anything else, such as `nullable`, returns a 400.

**3. Delete sampling parameters.** `temperature`, `top_p` and `top_k` are removed on Claude Opus 5.6, Claude Sonnet 5.6, Claude Opus 5.5, Claude Opus 5, Fable 5/5.1/5.2, Opus 4.8 and Opus 4.7, and sending one returns a 400. Claude Sonnet 5.6 alone can accept a default value, and only before API version `2026-10-21`.

**4. Check the platform before asking for speed.** `speed: "fast"` is a 400 on both models unless the Fast Mode page lists it for the platform in use.

**5. Read `stop_reason` on success.** When output never matches its schema, the response is still a 200, with `stop_reason: "schema_enforcement_failed"`. Test for that value before parsing. On Amazon Bedrock the same condition arrives as a 400, so it surfaces in the error path there.